`AnthropicVertex` is the Python SDK client that a platform uses to send an end customer's Enterprise Frontier Safeguards (EFS) requests to Claude Models on Google Cloud (Google managed), where EFS is in beta. Install the SDK's Google Cloud support first. Give the client your project ID and a region where you saved a bucket, such as `us`, and pass the end customer's user profile ID in `user_profile_id`.

```python
from anthropic import AnthropicVertex

client = AnthropicVertex(project_id="my-project", region="us")

message = client.messages.create(
    model="claude-fable-5-2",
    max_tokens=256,
    messages=[{"role": "user", "content": "Hello"}],
    user_profile_id="uprof_011CZkZCu8hGbp5mYRQgUmz9",
)
```